`ca_file`, the key written in full as `upstream.tls.ca_file`, has no default in the Claude Enterprise MCP tunnel stack. It holds the path of a CA (certificate authority) bundle that verifies the `https://` routes of `mcp-proxy`. The operator has to mount that bundle in the proxy's container. Helm installs do so with `gateway.extraVolumes` and `gateway.extraVolumeMounts`, while Docker Compose installs use a read-only bind mount on the `mcp-proxy` service.